Speed-critical applications on the Claude API need the shortest response times available without giving up high intelligence. A time-sensitive task such as summarizing customer feedback in two sentences is one example. The model Anthropic points to for this kind of work is Claude Haiku 5.5, and a request selects it with the model ID `claude-haiku-5-5`.